**Q: Running `claude -p` from a script, no permission host. Tool calls that would normally prompt me keep getting denied. Why?**

Nobody is there to answer the prompt. A permission host is something that receives permission prompts for a non-interactive run, such as an MCP tool passed with `--permission-prompt-tool` or an Agent SDK `canUseTool` callback. In a Claude Code `-p` run outside `dontAsk` mode that has no such host, a call that would prompt you is denied unless something approves it.

A `PermissionRequest` hook is one thing that can approve it. Claude Code runs these hooks when it would otherwise auto-deny a call that can't prompt, so a hook returning a `decision` object with `behavior` set to `"allow"` lets the call proceed.